A lighthouse museum volunteer typed up an old keeper's diary as `document.txt`, and the site's developer wants a single summary without storing anything first. The Claude Messages API accepts the contents inline, so no upload and no `file_id` are involved. In Python, read the file and drop its text into a user `text` block with an f-string:

```python
client = anthropic.Anthropic()

with open("document.txt") as f:
    text_content = f.read()

response = client.messages.create(
    model="claude-opus-5-6",
    max_tokens=1024,
    messages=[
        {
            "role": "user",
            "content": [
                {
                    "type": "text",
                    "text": f"""Here's the document content:

{text_content}

Please summarize this document.""",
                }
            ],
        }
    ],
)

for block in response.content:
    if block.type == "text":
        print(block.text)
```

The closing loop goes through `response.content` and prints `block.text` only for blocks whose type is `"text"`. The same inline approach serves formats that the `document` block doesn't support, such as .docx and .xlsx, once they are converted to plain text.